**Q: I just installed the IP Counsel plugin from Anthropic's claude-for-legal repo. What am I supposed to run first?**

Run the cold-start-interview skill. In the ip-legal plugin (the IP Counsel plugin) of the GitHub repository anthropics/claude-for-legal, this skill interviews the lawyer to learn their IP practice and then writes their practice profile, the document that records how that practice works. The skill's description is explicit about the order: "This is the ONLY skill that should run on a fresh install." Start with the interview, and move on to tasks such as trademark clearance or cease-and-desist drafting once the profile has been written.